**Our audit of a multi-model Claude API app found two kinds of lost thinking. Who gets the ticket for each, engineering or product?**

Split them by cause. A prefix break means your harness changed earlier content in the conversation, so the thinking blocks after it no longer match. That is a harness bug and belongs to engineering.

A `model_binding_mismatch` entry on the turns served by an older model after a mid-conversation switch means something milder: that model cannot read the thinking blocks a newer model produced, so they were dropped. Nothing in the history was edited. File it as "reasoning lost by routing", give the number of conversations and turns affected, and list it beside the prefix breaks. The product owner then decides whether the routing is worth that loss.